# Support reply: "I excluded search results and my token counts didn't move"

**Ticket.** A developer calling the Claude Messages API with `claude-opus-5-6` changed the web search tool as shown here, and reports identical token usage and some search results still present in responses.

```json
{
  "tools": [
    {
      "type": "web_search_20260318",
      "name": "web_search",
      "response_inclusion": "excluded"
    }
  ]
}
```

**Reply.** Both observations are expected.

On `web_search_20260209` and later, `allowed_callers` defaults to `["code_execution_20260120"]` instead of `["direct"]`. That field controls whether Claude calls web search directly or from code execution. The second mode is called dynamic filtering: Claude writes and runs code that filters the results before they reach the context window. It is available with Claude 4.6 and later models and Claude Mythos Preview.

The `response_inclusion` parameter affects only what the API sends back to you. With `"excluded"`, the nested `server_tool_use` and result block pairs are dropped when a completed code execution call in the same response consumed them. Claude reads the code's output rather than those blocks, so removing them leaves token usage as it was. The setting suits agentic workflows that have no use for raw search content, and the default, `"full"`, keeps the blocks.

The results you still see fall into one of two groups that are always returned in full: results from direct calls, and results from code execution calls that paused before completing. You receive them so that you can send them back in the next request.

Keep the tool version in mind if you reuse this definition. Every web search version accepts `allowed_callers`, alongside the optional `max_uses`, `user_location` and one of `allowed_domains` or `blocked_domains`. Only `web_search_20260318` and later accept `response_inclusion`.